A corporate trainer runs workshops over Zoom and wants a small quiz tool that participants use without leaving Zoom's own application. The contractor she hires looks through the Zoom Marketplace app types and finds none named for this purpose.

What she wants is covered by Zoom Apps, meaning apps that run inside the Zoom client. The App Types reference in the partner-built Zoom plugin for Claude (part of Anthropic's knowledge-work-plugins repository) lists Zoom Apps as a feature that a General App can include, and its three app types are General App, Server-to-Server OAuth and Webhook Only. Its decision guide answers the need "Build in-client app" with "General App + Zoom Apps".

The contractor therefore creates a General App and includes Zoom Apps in it. This runs in the opposite direction from an SDK embed such as the Meeting SDK, which places Zoom meetings inside the developer's own app.